A tailor's shop uses an agent that records customers' fitting notes. During a tidy-up at lunchtime, the developer retired the place where those notes are kept, while two fittings were still in progress. Both chats carried on normally, but the afternoon's notes are not in the store.

The retired resource was a Claude Managed Agents memory store, and archiving one has these effects:

- Writes to the store are blocked.
- Existing sessions continue running, but their writes don't reach the archived store.
- New sessions can't reference it.
- There is no unarchive, so the change is permanent.

A session that keeps running is therefore no evidence that its notes are being saved. Future sessions need a memory store that has not been archived. Keep `.archive()` out of cleanup routines for a production memory store, and archive or delete only when that is explicitly requested.